Longer-lived content goes toward the front and shorter-lived content follows it: that is how to lay out a Claude API prompt in which sections need different cache lifetimes. A block marked `{"type": "ephemeral", "ttl": "1h"}` may precede a block marked with the default 5-minute `{"type": "ephemeral"}`, while the reverse arrangement, a 5-minute entry followed by a 1-hour entry, breaks the rule. Claude prompt caching supports this practice of mixing different TTLs within one request only in longer-before-shorter order.